A Claude for Government member who looks for an **Export** button on the **Import and export** page of Claude Desktop may not find one. The button stays absent as long as the feature for moving data to another computer is switched off, and it shows up when an administrator switches that feature on. Tenant administrators and organization owners control this through the admin portal setting **Export and import between computers**.